Nayid Orozco is the AI Solutions and Delivery Manager at Prosper Global, a global humanitarian organization, and is responsible for its Claude deployment. In an interview with Anthropic, Orozco stated the organization's priority for the future of the technology: "The way we most want to influence where AI goes in humanitarian work is pushing the benefits outward to local actors, rather than keeping them inside large organizations."